**Referring to a tool by name inside a Claude tool result**

To point at a tool from within `tool_result` content in the Claude Messages API, give its name as a string of letters, digits, underscores and hyphens, at least 1 and at most 256 characters long. That string is `tool_name`, and a `cache_control` value may accompany it. The block carrying the name is the tool reference block, whose type is `tool_reference`.

```json
{"type": "tool_reference", "tool_name": "lookup_order", "cache_control": {"type": "ephemeral"}}
```